A product marketer at a software company keeps finding the same product written three ways across the website, sometimes with "the" in front and sometimes with a ™ symbol. She wants a checklist of what her team has to settle. The brand-review skill in the marketing plugin of Anthropic's knowledge-work-plugins repository covers this under terminology management, the upkeep of a brand's preferred words. For product and feature names it lists five things to decide: the official capitalization, when to use the full product name and when shorthand will do, whether "the" goes before product names, how versioning is handled in copy, and when trademark and registration symbols are required and when they are left out. When brand guidelines are configured, the skill's review also checks that product names, feature names and branded terms are capitalized and formatted correctly.